**Q: We're configuring the legal-clinic plugin next week and I like to arrive prepared. Which documents will the setup interview ask me for?**

The cold-start interview in Anthropic's claude-for-legal legal-clinic plugin collects five kinds of seed documents from the supervising professor. They are the clinic handbook, filing guides, local court rules, your intake form or forms, and one scrubbed example file. The interview reaches them after Part 0, which checks the supervising-attorney role, ethical preconditions and integration availability. According to the skill's preamble, the full 15-minute version has handbook content feeding `/ramp`, the student onboarding skill, and local court rules feeding `/draft`.